**What exactly makes Claude stop and run OAuth mid-conversation on an MCP connector?**

A transport-level HTTP `401`. On a connector that uses lazy authentication, meaning public tools work right away and sign-in is deferred until a protected tool is called, your server should fail the HTTP request itself with `401 Unauthorized` and a `WWW-Authenticate` header. Claude then pauses the tool call, runs the OAuth sign-in flow, and retries the same call with the new token.

A tool error delivered inside a `200` response doesn't have this effect. Since the MCP SDK wraps whatever a tool handler returns in a `200`, the `401` has to come from your HTTP handler. If the user's organization has Enterprise Managed Auth configured for the connector, the refusal triggers a silent token exchange and no prompt appears.